A print shop's order system turns customers' rough notes into job descriptions using Claude. Years ago it standardized on one general-purpose HTTP client, and the team won't swap it for the Anthropic PHP SDK. They still want each Claude API request tied to the OpenTelemetry trace of the order that caused it.

The SDK isn't required for that link. Over raw HTTP or with another client, a PHP application connects Claude API spans (the timed operations on the API side) to its own traces by injecting trace context into the request headers:

```php
use OpenTelemetry\API\Trace\Propagation\TraceContextPropagator;

TraceContextPropagator::getInstance()->inject($headers);
```

The `inject` call writes the context of the currently active span into `$headers`. So the order's span should be active when this line runs, and the same `$headers` should then be sent with the request to the Claude API.